Reading the entire Zoom documentation set is not meant to be a prerequisite for beginning a Zoom integration with Claude's partner-built Zoom plugin. A developer who has to pick a Zoom surface, settle on an architecture, or find which of the plugin's implementation skills fits the job can begin with a single entry skill built for those needs. That skill, part of the anthropics/knowledge-work-plugins repository on GitHub, is called `start` and runs as `/start`.